Where the workspace ID goes in a request to update a vault credential depends on the cloud platform. In the sample for Google Cloud (Anthropic managed), it is a URL segment: `/locations/global/workspaces/$ANTHROPIC_GOOGLE_CLOUD_WORKSPACE_ID/invoke`. The Claude Platform on AWS sample keeps its URL free of any workspace and carries the value `$ANTHROPIC_AWS_WORKSPACE_ID` in a request header instead. Both samples call the beta Update a Credential endpoint with `anthropic-beta: managed-agents-2026-04-01`, and the header used on AWS is named `anthropic-workspace-id`.